**Same thinking-off setting, accepted in one of our Claude API services and rejected in another. How come?**

Compare the model and the effort level in the two services, because support depends on both. Effort is the setting for how many tokens the model spends on its work. Some Claude models accept a setting that turns thinking off, or turns off only up-front thinking, at some effort levels, while other models reject it. Also see whether the failing service uses per-message effort, the form that varies effort between user turns, since these thinking settings may not combine with it. Look up the exact model in Anthropic's current thinking and per-message effort documentation before relying on any combination.